A marketing assistant at a family pet-supply store asks Claude for promotion advice and expects a month of dated posts with finished graphics to come back along with it.

The content-strategy skill in Anthropic's Small Business plugin delivers something narrower. Its brief is strategic output only, and it covers three decisions: what to push, what to offer and what to hold. No calendars and no assets are included. Those belong to a separate skill, `social-content-engine`. Adding Shopify and Stripe as data sources did not alter this boundary, even though the skill pulls Shopify product images and descriptions that flow into asset generation downstream. The assistant can use the brief to settle which products get attention and which wait, then turn to `social-content-engine` for the posting schedule and the materials.